`benchmark.json` is the output of Benchmark mode in skill-creator, a skill in Anthropic's claude-plugins-official GitHub repository that creates, improves and measures skills. It has four top-level keys. `metadata` carries information about the benchmark run, `runs` lists individual run results, `run_summary` gives statistical aggregates per configuration, and `notes` holds freeform observations from the analyzer. The file is located at this path:

```
benchmarks/<timestamp>/benchmark.json
```